**`Prompt is too long` and `Input is too long for requested model`**

`Prompt is too long` and `Input is too long for requested model` are request errors in Claude Code. Several related wordings fall in the same category:

- `Prompt is too long · automatic compaction failed:`
- `Prompt is too long · the provider said:`
- `Prompt is too long · compacted`
- `Compacted, but the messages alone are still`
- `Compacted, but nothing more can be compacted`

They can appear in the CLI, the Desktop app and cloud sessions.